**No `confirm` passed, mouse-only driver. What stands between Claude and a click?**

Nothing from the SDK. The beta computer toolset in the Claude Python and TypeScript SDKs has no built-in prompt and consults no person. Each tool that your driver class implements is on by default, and approval comes only from `confirm`, a callable you write. When you supply one, the SDK runs whichever calls it approves. When you don't, all calls run, and that covers every click.

A mouse-only driver constructs without `confirm` because the requirement applies to `type`, `key`, and `hold_key`. If you want a person to review clicks, pass a `confirm` that does the asking through your own code.